**Selecting media in Zoom Realtime Media Streams**

Zoom Realtime Media Streams (RTMS) lets a backend state which kinds of live media it wants. As described by the zoom-rtms skill, a reference in the partner-built Zoom plugin of the GitHub repository anthropics/knowledge-work-plugins, the choice is expressed as a bitmask: each media type has a number, and several are combined with bitwise OR.

| Type | Value |
|---|---|
| Audio | 1 |
| Video | 2 |
| Screen Share | 4 |
| Transcript | 8 |
| Chat | 16 |
| All | 32 |

Screen share is separate from video and has its own value. A request for audio together with transcript is `1 | 8`, which equals 9.

In the skill's manual WebSocket quick start, this number travels as `media_type` in the handshake request. The backend opens a signaling WebSocket to the `server_urls` found in the webhook payload and sends `msg_type: 1`, `protocol_version: 1`, `meeting_uuid`, `rtms_stream_id`, `signature` and `media_type`. The `meeting_uuid` field holds the meeting UUID or, for Video SDK, the session ID. Handling the responses and connecting to the media WebSocket come after that.

Transcripts have an additional control. Since the March 2026 protocol changes, transcript media handshakes support `src_language` and `enable_lid`, where LID stands for Language Identification. LID is enabled unless it is turned off, so avoiding automatic language switching takes both settings: `src_language` and `enable_lid: false`.

The same March 2026 changes widened the products that RTMS serves, adding audio and transcript scenarios for Zoom Contact Center Voice.